After a first design run, a postdoc holds a ranked list of candidate proteins and two doubts. Does the scoring tell real binders from proteins that do not bind? And do his candidates look like proteins that have been given to patients?

Binder Gauntlet, the binder design skill in Anthropic's anthropics/life-sciences repository, treats these as the two questions that arrive with every panel. Part 3 of its rubric answers the first with four controls, and `backtests.md` widens that check to marketed antibodies, published de novo binders and format-matched decoys, all public sequences. The second question concerns the properties a developability group computes first, and it has no answer key for miniproteins. So `backtests.md` supplies a public reference panel of marketed, clinical-stage and research small proteins with computed descriptor ranges, for his dossier to be read against.